Fatima recently joined a company whose Claude Code settings include `allowManagedPermissionRulesOnly`. In VS Code she pressed 2 on a permission card, the prompt that asks whether Claude may take an action, and her answer was No. She also noticed that the card had just two choices.

Both come from a change to the VS Code extension in Claude Code 2.1.331. Permission cards show only Yes and No when two conditions hold: `allowManagedPermissionRulesOnly` is set, and the card would otherwise offer an allow rule. On those cards, key 2 now answers No.

To approve an action on such a card, Fatima chooses Yes, and she presses 2 only when she means to refuse.